`verdicts` and the top-level `determination` work at different levels of a response file, your answer to a Safety Case in Enterprise Frontier Safeguards (beta). `determination` covers the whole case. The optional `verdicts` list holds one entry for each message judged separately, and it can skip messages. An entry has `item_id`, `determination`, and, with `violation`, an optional `policy_category`. Sending `null`, repeating an `item_id`, or naming one outside the case invalidates the file.

```json
"verdicts": [
  {
    "item_id": "msg_01XFDUDYJgAACzvnptvVoYEL",
    "determination": "violation",
    "policy_category": "cyber"
  }
]
```